The code behind a school timetable builder on `claude-haiku-5-5` only ever appends new turns, and its author has verified that. Still, the Claude API reports that thinking blocks are bound to a different conversation. The app calls Claude through a third-party chat framework that the author did not write.

The prefix check fails a thinking block when content before it changed after Claude produced it, so anything that alters requests on the way can trigger it. With someone else's proxy or library in between, compare what it sends with what your code sent. If they differ, point its maintainer to Anthropic's guidance on libraries, proxies, and gateways.

A middle layer might also remove the beta header `thinking-binding-controls-2026-08-01`. The sign is an error that still asks for the header, or one ending `block_binding: Extra inputs are not permitted`, which can also mean that thinking is off.